`invalid_grant` and `invalid_client` are two common Zoom OAuth errors described in the Zoom plugin's authentication guide, in Anthropic's knowledge-work-plugins repository. The guide attributes `invalid_grant` to an authorization code that has expired or was already used, and the solution is to restart the OAuth flow. It attributes `invalid_client` to wrong credentials, which is solved by checking the client ID and client secret.